**Q: The error details in my Claude Desktop SSH session literally tell me to set `sandbox.failIfUnavailable=false`. Since the tool suggests it, I assume that's the recommended fix?**

It isn't, and you shouldn't apply it. The details of "A required sandbox isn't available" can include this line:

```text
Set sandbox.failIfUnavailable=false to allow unsandboxed execution
```

Following the hint switches the sandbox requirement off, and the host still has no sandbox. Fix the cause instead. On a Linux host whose details say `dependencies are missing`, check the host first, install the sandbox dependencies, and send a message in the session. If the host runs Windows, where Claude Code reports no sandbox, use a macOS or Linux host.